Explore what Claude can do for you is a Claude Academy item aimed at people who are new to Claude. The learner tells Claude their role, and in return gets a personalized guide to the capabilities that will matter for their work. It appears in the "Start here" group of the "Claude for personal use" collection.